**Paging through a very long transcript**

Oleg builds a desktop viewer for his studio's agent runs. Some conversations hold so many messages that showing them all at once makes the window sluggish, and he wants to load fifty at a time.

The Python Agent SDK function `get_session_messages()` retrieves the messages from a past session and supports this directly:

```python
def get_session_messages(
    session_id: str,
    directory: str | None = None,
    limit: int | None = None,
    offset: int = 0
) -> list[SessionMessage]
```

`session_id` is required. `limit` caps the number of messages returned, and `offset` skips messages from the start. `directory` names the project directory to look in, and omitting it searches all projects. The function is synchronous and returns immediately, so Oleg calls it without `await`. His second page of fifty looks like this:

```python
from claude_agent_sdk import get_session_messages

page_two = get_session_messages(
    "550e8400-e29b-41d4-a716-446655440000", limit=50, offset=50
)
```